Devraj manages the office of a small family import business, and his brother has asked him to look over an add-on before connecting it to a trading account. His first question is who actually built it and whether anyone has checked that the maker is who they say they are.

The add-on is the Revolut X plugin in the Claude marketplace, which lets people check balances, view orders, analyze markets and backtest trading strategies through natural language in Claude. Its listing names Revolut LTD. as the maker and shows the developer tier "Verified". The marketplace explains the label this way: "Verified plugins come from developers whose identity Anthropic has verified."

Devraj can therefore tell his brother that Anthropic has verified the identity of the developer behind the Revolut X plugin. The wording of the label concerns the developer's identity. A "Learn more" link sits beside the explanation.